**What a slash-command template may and may not do**

Kofi develops software for a catering company. He plans a slash command that takes a guest count as a number, includes a picture of the menu, and also saves the booking. Before coding it as a Model Context Protocol (MCP) prompt, a parameterized message template, he checks the rules.

Anthropic's `build-mcp-server` skill lists three constraints on prompts. Arguments are string-only, with no numbers, booleans or objects, so Kofi accepts the guest count as a string and converts it inside the handler. The result is a `messages[]` array that can include embedded resources or images as well as text, so the menu picture is allowed. The handler has no side effects, because it just builds a message.

Saving the booking therefore cannot live in the prompt. An operation with side effects belongs in an MCP tool.